"Visit our website and register first, then come back" is the instruction that a tide-and-weather service for sailors currently gives anyone who wants its connector in Claude. The developer would like newcomers to get an account without that detour.

Sign-up from a connector, part of signing in with Claude, removes the separate trip. New users create their account with the sailing service while they are adding its connector. The offer appears as a dialog box with a **Continue with Claude** option, displayed when someone adds the connector from the Connectors Directory or from a chat suggestion. Clicking it asks the service to sign the person in with Claude and skip its login form. Signing in with Claude is a Beta Service, so its behavior can change and it might not be suitable for production use.